A coffee roastery's wholesale ordering bot has a small shell script meant to show where Anthropic sends alerts about the company's account. The script gets a `404`, and the developer assumes the path has a typo.

The path, `/v1/organizations/webhooks`, is correct. It belongs to organization webhooks, a beta feature of the Claude API managed through the Admin API. Two unrelated mistakes return an identical `404` there: leaving out the beta header, and using a kind of credential these requests don't accept. The status code alone can't tell them apart, so check both.

Every request needs this header, which the SDK and the CLI send for you:

```
anthropic-beta: webhooks-2026-10-07
```

Three kinds of credential are accepted: an Admin API key, an access token with the `org:admin` scope, or a personal or service account key scoped to the organization.